**A classifier that explains itself at length**

Consider a support-ticket classifier on the Claude API whose replies walk through several sentences of explanation before naming a category. Those sentences cost time, since output is written token by token. Describing the wanted form in the prompt, and preferably showing a sample reply, removes the narration. This lever is called specifying the output shape. It can remove too much: if the task also needed a short justification and the shape dropped it, the reply is quicker but incomplete. Running the application's quality eval on the shaped prompt shows whether anything necessary was lost.